**Locked-down Linux host with an allowlist. Besides the two preinstalled Claude Desktop programs, what else must SSH users be able to run?**

On every SSH host where you preinstall Claude Desktop's remote server and Claude Code in `/usr/libexec/claude-desktop-ssh`, let SSH users run `/bin/sh`, plus `stat` and `readlink` from `/usr/bin` or `/bin`. That `stat` must accept the `-c` option, as the one in GNU coreutils does.

The ownership check for the preinstalled files uses the same option, so you can try it while signed in as an SSH user:

```bash
stat -c '%U:%G %a %n' /usr/libexec/claude-desktop-ssh
```

Remember to add both installed files, the remote server and Claude Code, to the host's application allowlist as well.